**I'm picky about where I work and what kind of place it is. With the Snagajob plugin for Claude, can I narrow things down, or do I just get one big list?**

You can narrow it down. The Snagajob plugin for Claude searches hourly and part-time jobs near you, and a search can start from any of three things: a job title, a location or an industry. Filters are available for location, industry and job type. Someone who wants part-time work in one particular town, for instance, could set the location and the job type and then browse what matches. The Snagajob listing in the Claude marketplace describes the results as coming from employers that are actively hiring near you.